A project manager asks the IT team to make Claude Desktop show the department's name in its window, so staff recognize it as the agency's connection. A technician finds two promising settings and prepares to add them to the device profile.

With Claude for Government, that effort would not last past sign-in. The `deploymentDisplayName` and `deploymentDisplaySubtitle` keys name the connection in the Claude Desktop window, but they are discarded once the app downloads the user's configuration after sign-in. Both should be left unset in the profile.

The technician's profile needs only the connection keys: `bootstrapUrl`, `disableDeploymentModeChooser`, and, on Claude Desktop 4.16336.0 or later, `deploymentMode`. If the department wants to show users some text, the configuration that the app downloads includes a banner message, which administrators manage in the Claude for Government portal.